**My plan: flip the server setting that disables dynamic workflows on self-hosted Claude Managed Agents, then tidy up agent definitions next week. Any problem?**

Reverse the order. While dynamic workflows (the beta feature in which agents write scripts that start many agents) are off on the server, you can't start a session with an agent that still has them, so those agents would be blocked until the cleanup. Before touching the setting:

1. List your agents and find those with multiagent type `multiagent_20261001`.
2. Have each owner turn workflows off in the agent's workflow settings.
3. Where a scheduled deployment or a client uses an earlier version of such an agent, ask its creator to move to the new version.

Then disable workflows in the settings file and apply the change.